Two needs push a Google Cloud user who wants faster Claude output toward one specific platform: using Claude Opus 5.5, or using Managed Agents. Claude Models on Google Cloud (Google managed) lists fast mode for neither. A project limited to Messages API calls on Claude Opus 5.6, Claude Mythos 5.2 or Claude Fable 5.2 can get fast mode, the higher output speed option, from both Google Cloud platforms. The one that also covers those two extra needs is Claude Models on Google Cloud (Anthropic managed).